A rock-climbing route advisor asks Claude for quick replies by sending `speed: "fast"`. Ordinary questions work. When a question is declined and resent to a backup model, though, the resend comes back as a 400 error that names `speed`.

The resend is made by client-side fallback, the beta SDK middleware on Claude Platform that retries refusals on listed models. A retry carries the original request's settings, and the fallback model might not accept all of them. `speed: "fast"` is a common cause.

The fix belongs on the fallback entry, the list item for that backup model. Give the field named in the error a different value, or `null` to remove it:

```json
"speed": null
```

Other fields are fixed the same way, with one caveat: in a stream, the TypeScript, C#, Java and Ruby SDKs apply only `model` and `speed` from an entry.